Setting the region in code takes a different spelling in each Anthropic SDK for Claude Platform on AWS, which supports all AWS commercial regions. C# has `AwsClientOptions.AwsRegion`, Java and Rust have `.region()`, Go has `AWSRegion`, and TypeScript and PHP share `awsRegion`. Setting the `AWS_REGION` environment variable works in place of any of them. In Python, the argument passed at client creation is `aws_region`:

```python
from anthropic import AnthropicAWS

client = AnthropicAWS(aws_region="us-west-2")
```